**First device-management profile on a running Claude Desktop app**

Suppose Claude Desktop started with no device-management profile, and one then applied for the first time. If that profile set more than the app-behavior keys, and the app would run on it after a restart, v3.1623.0 (released 2026-10-20) applied no waiting period. The change concerned the managed configuration key `relaunchEnforcementHours`, and it held only when all of those conditions were met.